`unrestricted` networking in a Claude Managed Agents environment (beta, header `managed-agents-2026-04-01`) lets anything in the sandbox leave it. For that reason it should not be used to get past the errors that the Claude API returns for restricted calls from a `limited` sandbox. This holds even when the error message closes by suggesting a sandbox with full or unrestricted network access. The right response is to move the failing calls out of the sandbox.